Imagine a dashboard that counts refused turns in Claude Managed Agents by testing whether `stop_reason.type` equals `"refusal"`. Its total can come out too low. A turn that a safety classifier stopped may produce a `session.status_idle` event whose stop reason reads `"end_turn"`, and that single test lets such a turn slip past. The fix is a second comparison on the same event, counting the turn when either field says `"refusal"`. The second field is `stop_details.type`. This applies to the beta of streaming refusals in Managed Agents on the Claude API and Claude Platform on AWS.